Late on a Friday, a freelance C++ programmer named Tobias adds Zoom meeting support to a client's Windows app, and Visual Studio suddenly claims that a common fixed-width integer type doesn't exist.

The message is `Error C2061: syntax error: identifier 'uint32_t'`. The Zoom plugin in Anthropic's knowledge-work-plugins repository lists it among compiler errors for the Zoom Meeting SDK on Windows and treats it as a matter of include order. Its checklist says `#include <windows.h>` must be the first include in every file, with `#include <cstdint>` placed directly after it:

```cpp
#include <windows.h>
#include <cstdint>
```

The rule covers every file in the project, so Tobias checks each one rather than only the file where the error appeared. The plugin points to its Build Errors Guide (`build-errors.md`) for more detailed solutions.